**`ResourceInitializationError` on a Claude apps gateway ECS task**

`ResourceInitializationError` stops a Claude apps gateway task on Amazon ECS before the gateway has written any log output. It has two causes. The task's execution role may be unable to read the secrets in AWS Secrets Manager, or the private subnets may lack a network path to Secrets Manager or to Amazon ECR, where the gateway image is stored. To fix the permissions cause, grant the execution role `secretsmanager:GetSecretValue` on the ARNs of the three secrets whose names start with `gateway-`.